**In what order should a Python client attach to a Managed Agents session?**

Subscribe first, catch up second. A client that lists past events and only then subscribes can lose whatever happens in the gap. Anthropic's async reference tool loop for Claude Managed Agents (beta), which needs Python 3.11 or later and `anthropic` 2.19.0 or later, uses this order:

1. Open the live feed: `async with await sessions.events.stream(session.id) as stream:`.
2. Await `sessions.retrieve(session.id)` and stop if its `status` is `"terminated"`.
3. Replay history: `async for event in sessions.events.list(session.id)`.
4. Read new events: `async for event in stream`.

`sessions` is `AsyncAnthropic(max_retries=10).beta.sessions`.